A developer at a publishing company runs a home-made loop in which Claude asks for close-ups of dense infographics and reasons about them at length. On hard questions the output sometimes ends partway through, and her program treats the fragment as a finished answer.

The Claude Cookbook zoom tool notebook, written in Python and using claude-fable-5, addresses this. The zoom tool crops a region Claude requests from the full-resolution original image and returns it magnified. Around it runs an agentic loop, meaning code that keeps exchanging zoom calls and crops until Claude answers.

That loop includes stop-reason handling, which is code that acts on why each of Claude's turns ended. It keeps long, thinking-heavy turns from silently truncating. When she lifts the zoom tool into her project, she should bring the stop-reason handling along with the cropping code.